The Model Context Protocol, abbreviated MCP, is an open-source standard for connecting AI applications to external systems. An AI application here means software such as Claude or ChatGPT, and an external system means something outside that application, such as a database, a search engine or a set of local files. MCP gives these connections a standardized form.